A courtroom-drama game streams a witness's replies word by word, and playtesters complain about the wait. The studio also wants a smaller Claude API bill and hopes one setting can fix both problems.

Fast mode on Claude Platform addresses only the wait. It delivers up to 2.5x higher output tokens per second with no quality cost, and it bills at twice the standard token prices. Because it buys speed and saves nothing, it comes last in the order of cost levers to try, after even the multimodel strategies.

The studio should look for savings in the earlier levers, beginning with prompt caching, which also makes responses faster. Fast mode is then a deliberate purchase for scenes where output speed justifies double the price. When tallying spend, any response whose `usage.speed` is `"fast"` must be priced at the fast mode rates.